Before a colleague deploys an agent demo into a sandbox account, cloud administrator Ingrid asks which identities will act in AWS and whether the resulting app has a login.

The onboarding guide of Anthropic's riv2025-long-horizon-coding-agent-demo says the harness, the system that runs the agent, uses AWS IAM throughout. The AgentCore container runs under the `claude-code-agentcore-role` IAM role. GitHub Actions uses OIDC with a dedicated IAM role that is configured in the CDK stack, `infrastructure/lib/claude-code-stack.ts`.

The generated app, Canopy, is different: it uses API Gateway without auth, because it is a demo app.

The repository is archived and receives no security patches. Its README tells anyone adapting it to review the IAM policies, the command allowlist and the test-verification gates before deploying to an account that holds real workloads or data.